**Q: Honestly, can I skip the reading and let the claude-for-legal cold-call-prep skill get me through class?**

No. The cold-call-prep skill in Anthropic's Law Student plugin describes itself this way: "Not a replacement for reading the case. A test that you actually did."

Its stated rationale is that "Cold-calling lives or dies on preparation." The professor has read the case dozens of times and knows the questions, while the student has read it once. The skill aims to narrow that gap by predicting likely question patterns for the case, drilling you on them, and surfacing what you haven't locked in. All of that assumes you have done the reading first, since the drill withholds answers and depends on text you've absorbed.